Two things break at the same moment on a fintech team's build system: the merge queue stalls and the error rate jumps. The developer on rotation asks whether she should expect one interruption or two. The `ONCALL.md` policy in Anthropic's On-Call Kit gives a default and an exception.

By default, two page-severity findings at once, meaning two findings serious enough to page a human, produce two pages and two entries in `paging-log.md`. The exception depends on correlation. If correlation says both symptoms share one cause, a single page goes out, and it names both symptoms. The policy points to triage step 3b for this. So if her stalled queue and rising errors trace to one cause, she gets one page mentioning both; otherwise she gets two.